Ingrid manages developer workstations for a research laboratory and pushes Claude Code options to every machine through device-managed settings. After an update in the service, her proxy helper script stops being called and the default permission mode she set has no effect.

A breaking change in Claude for Government release 2026.11.24.1 explains this. It applied to the Claude Code command-line tool in organizations whose **Config** page has no **Claude Code** section. In those organizations the tool stops running helper commands such as `proxyAuthHelper`, and it ignores keys such as `permissions.defaultMode`, `modelPicker`, and `policyHelper` in devices' managed settings. After sign-in, it also no longer contacts `api.anthropic.com` before it fetches a web page. Ingrid opens her organization's **Config** page, finds no **Claude Code** section, and concludes that her workstations can't rely on those helpers and keys.